**Template, parameter and context guidelines for action instances**

"Use Correct Template", "Validate Parameters" and "Provide Rich Context" are three guidelines for the agent in the Actions Specification (v2) of the Claude Agent SDK email-agent demo. They apply to action instances, which are templates that the agent fills in to make one-click buttons. The first says to match the template to the specific operation needed. The second says to provide every parameter that the template's schema requires. The third says to include a description with full details of what the action does.

```typescript
templateId: "send_payment_reminder_acme",
description: "Invoice #2024-001 ($5,000) is 15 days past due"
```